**An unfamiliar value in a settings inventory**

Hannah maintains a Ruby script that copies each Workspace's settings from Claude Platform into an internal spreadsheet. The script translates every known value of the Workspace field `safeguards_storage` into a readable label, and she is refreshing that lookup table while upgrading the SDK.

One entry needs adding. Version 2.23.0 of the Anthropic Ruby SDK, released on 2026-12-18, added the value `none` to Workspace `safeguards_storage`. That value is for zero data retention.

```
safeguards_storage: none   (zero data retention)
```

Hannah moves to 2.23.0 or later and labels `none` as "zero data retention" in her table. She also makes sure the script treats `none` as a real value with that meaning and does not report it as a blank or missing setting.